The delete endpoint of the Message Batches API dates from December 19, 2024, when Anthropic added support for it. The Message Batches API is the Claude API feature for processing large batches of messages asynchronously. The endpoint arrived two days after that API became available without a beta header on December 17, 2024.